A solo practitioner has last month's demand letter on her laptop, but the brief that best shows her style is at the office. She wants to share one now and deal with the other later.

The litigation-legal plugin's `cold-start-interview` skill (GitHub repository anthropics/claude-for-legal) allows this. The interview asks for seed documents, which are exemplars such as a board memo, hold template, demand letter, risk memo, case theory memo or seed brief. For each upload, the skill has Claude say: "Paste the contents, share a file path, or say 'skip for now.' If you skip, I'll flag the gap in your practice profile so you can fill it later." Claude is then supposed to actually wait. She can paste the letter or give its path, and say "skip for now" for the brief, which leaves a flagged gap in the practice profile that the interview writes.